Chiara is planning a phone app for a climbing gym, built in React Native, with a chat screen that reaches Claude through AWS Bedrock. Her Jest tests are set to the `"jsdom"` environment. She is about to add Anthropic's Bedrock library to the app and to those tests.

Both parts of the plan fall outside what the Anthropic SDK for AWS Bedrock (`@anthropic-ai/bedrock-sdk`) supports. React Native is not supported at this time. Under Jest, the library supports version 28 or greater with the `"node"` environment, and `"jsdom"` is not supported at this time.

Chiara moves the JavaScript that uses the library to a supported runtime, choosing Node.js 18 LTS or later in a non-EOL version, and runs its tests in Jest's `"node"` environment. Developers interested in other runtime environments can open or upvote an issue on GitHub, so she upvotes or opens one for React Native.